How much latency an integration can accept, how much data it moves and what its infrastructure constraints are: these three considerations decide how it should get updates from an API. They are the criteria that Anthropic gives in "How to integrate APIs seamlessly," dated October 27, 2025, for choosing between webhooks, where updates are delivered to the client, and polling, where the client keeps asking for them.